After two months of rewriting pages and promoting a spring offer, Kwame has to tell the owners of a climbing gym whether any of it paid off. He wants figures on search traffic, on sign-ups and on the promotion itself.

Rampify, a plugin in the Claude marketplace, measures results in three ways that fit his three questions. Search Console performance shows how the site is doing in Google search; connecting Google Search Console is optional and is what adds that performance data. Conversions by goal cover outcomes such as the sign-ups he cares about, and this measurement works with Rampify's tracking script. Campaign tracked links cover promotions like the spring offer. Among the plugin's listed tools are `create_campaign` and `create_tracked_link`. Kwame can review all three kinds of results through Claude with a Rampify account that has the gym's site added.